Suppose a sandbox on a self-hosted Claude Managed Agents server must call `api.example.com` on port 8443 through the egress gateway. The entry `api.example.com` doesn't cover that, because a name without a port permits 443 for `https` and 80 for `http`. Writing `api.example.com:8443` permits 8443 and no other port. Such exact public hostnames belong in `egress.allowed_hostnames` (`CMA_EGRESS__ALLOWED_HOSTNAMES`), which requires `egress.gateway_enabled: true`.